The binder-gauntlet skill, kept in Anthropic's anthropics/life-sciences GitHub repository, is a validation and developability gauntlet for de novo designed protein binders and miniproteins, and it applies to any protein target. Its description aims it at cases where designs have been scored only by a structure predictor's confidence metrics, namely ipSAE, ipTM and pAE. The skill is meant to run before binder designs are ranked, filtered or finalised, and also at every selection round of a design campaign so that its results steer the campaign.